Adopting a `compaction` block is the step that completes on-demand compaction in the Claude API (beta `compact-2026-09-04`). The block is a signed summary returned by a compaction request, and the first request sent after it arrives adopts it. That request drops from the front of the history exactly the messages the compaction request carried and places the block first, as an `assistant` message of its own. The API also accepts the block as the first content block of the first kept message. Turns appended since the compaction request remain in place with their thinking, and that thinking continues to verify.